A financial firm may want more from Claude than connections to data providers, such as ready frameworks for valuation or financial analysis and expert help in rolling the product out. The offering that covers these needs is Claude for Financial Services. Alongside financial data connections, customers receive specialized Skills built for institutional-grade analysis, plus implementation support from experts through onboarding tailored to them, training, and best practices.